**Question:** My understanding is that the Admin API can do everything the Console does for EFS workspaces. True?

**Answer:** Not quite. Two situations call for creating an Enterprise Frontier Safeguards (EFS) workspace in the Claude Console instead of with the Admin API.

The first you can know in advance: you need Anthropic's approval of a user profile for your whole application. The Console can request that approval, so create the workspace there.

The second shows up when you make the call: the Admin API request to create the workspace returns `baa_confirmation_required`. When you see that code, switch to the Console and follow **Create workspace** on the Workspaces page. Outside these two cases, the Admin API is a valid way to create the workspace.